**Q: I run programs at a county agency and want the overall picture. What results has Binti delivered for child welfare agencies in general?**

Anthropic's case study on Binti credits the company with four overall results for the more than 550 agencies it supports. Binti helped agencies reduce time spent on administrative work by 20-40%, increase the number of foster and adoptive families approved annually by about 30%, and reduce the number of days to approve those families by about 18%. It also helped agencies approve over 100,000 foster and adoptive families in total. The case study presents these as Binti's overall impact and then says that, with Claude, Binti is able to drive even greater impact.